Before submitting a rewritten usage guide to Anthropic's Terraform provider, a technical writer named Joon asks a simple question: after Anthropic accepts the text, who owns it?

Joon keeps his ownership. Under the Individual Contributor License Agreement (CLA) v2.2 for the Anthropic Terraform project, in `CLA.md` of the anthropics/terraform-provider-anthropic repository, the contributor reserves "all right, title, and interest in and to" their contributions. One exception is carved out: the license that the agreement itself grants to Anthropic, PBC and to recipients of software distributed by Anthropic. The agreement counts original work submitted for documentation of a product as a contribution, so Joon's guide is treated the same way as code. He grants the license, and everything outside that license stays reserved to him.